# Design note: an internal tool around Update Plugin

This note sets constraints for a tool that wraps Update Plugin, `POST /v1/organizations/plugins/{plugin_id}`, the Plugins API endpoint that changes and pins the version of an organization-owned Plugin served to members.

**Eligibility.** The tool targets Claude Enterprise organizations, the only kind with the Plugins API. It will not work for Claude Platform (Claude Console) organizations or for organizations that have HIPAA readiness enabled.

**Scope.** Serving a version and configuring installation are separate writes. Update Plugin leaves installation settings alone, so any feature for them must call `/v1/organizations/plugins/{plugin_id}/installation_settings/{target}`.

**Throughput.** One budget of 60 requests per minute applies per organization, shared among all Plugins API requests that create, change, or delete something. A single throttle for all the tool's Plugins API writes matches that better than one per endpoint.

**Error handling.** The tool branches on `error.details.error_code` rather than on status alone. Three codes arrive with HTTP 400: `cmek_key_disabled`, `cmek_key_network_blocked` and `scan_failed`. One arrives with 403: `sandbox_egress_restricted`. Two arrive with 409: `scan_pending` and `skill_name_taken`. A fallback branch covers the general HTTP errors.

**Name conflicts.** `skill_name_taken` deserves its own message. It applies to a Plugin in the organization's library marketplace when a version other than the served one would add a skill named like an organization skill that the Plugins API does not list. Since that skill is not listed by the API, the tool shows the operator the value of `details.skill_name`, which holds the conflicting name.